**How to page through Asana task search by hand**

The asana plugin in Anthropic's anthropics/claude-tag-plugins repository ships the asana-api skill, whose file references/api.md documents Asana REST API endpoints. Task search is one of its topics, alongside users and workspaces, projects and sections, tasks, stories, subtasks and dependencies, tags, attachments, custom fields, teams and portfolios, webhooks, the Batch API and audit log events. This how-to covers a limit that is specific to search.

**Find the workspace.** The search path contains a workspace's `gid`, its string identifier. `GET /workspaces` returns the workspaces and organizations the caller belongs to. When several come back, `GET /workspaces/{workspace_gid}` describes one, and its `is_organization` field tells whether it is an organization or a bare workspace. `GET /workspaces/{workspace_gid}/users` lists its members.

**Know the limits.** `GET /workspaces/{workspace_gid}/tasks/search` is premium only. It has no offset pagination, and it returns a maximum of 100 results whose order is unstable.

**Page manually.** The reference's method is to sort on `created_at` and add the `created_at.before` filter. The first request below sorts, and the second adds the boundary, with TIMESTAMP as a placeholder.

```
GET /workspaces/{workspace_gid}/tasks/search?text=invoice&sort_by=created_at
GET /workspaces/{workspace_gid}/tasks/search?text=invoice&sort_by=created_at&created_at.before=TIMESTAMP
```

Both paths are relative to `https://app.asana.com/api/1.0`. Manual paging is unnecessary for `GET /projects/{project_gid}/tasks`, which is offset-paginated.